**Q: My `/resume` list in Claude Code is missing sessions from my other repos. Were they deleted?**

Most likely the picker is just filtering them out. Claude Code 2.1.108, released April 14, 2026, changed the `/resume` picker to default to sessions from the current directory. Sessions that belong to other projects aren't in that default view.

To see them, open `/resume` and press `Ctrl+A`, which shows sessions from all projects. If you launched Claude Code in one repository and want a conversation from a different one, that shortcut widens the list so you can find it.